Pro, Max, and Ultra subscribers looking for a way to choose between local and cloud execution of Claude Cowork tasks will not find such a setting. On October 6, 2026, new tasks on these plans began running in the cloud on every surface. Anyone still configured for local-only use was moved over at the next launch of the Claude Desktop app, with a notice and no route back. The control that had allowed local-only tasks, "Only on your computer" under Settings > General, was removed on that date.